**On-demand compaction on the Claude API**

Compaction replaces the older part of a conversation with a summary. Models with preserved thinking check that the conversation before a replayed `thinking` block is unchanged, which makes compaction delicate: an application wants to shrink the history and still keep the reasoning in its recent turns. On-demand compaction, beta `compact-2026-09-04`, is the append-only way to do this for background compaction (the summary is written while the conversation continues) and keep-tail compaction (recent turns stay verbatim after the summary). Thinking in the kept turns remains valid.

The application asks for a summary by adding one field to a request:

```json
"compaction": {"type": "summarize"}
```

The rest of that request is a copy of something the API has already seen. Its `messages` are exactly those of a request that was sent earlier. It goes to the model the conversation runs on, with the conversation's `system`, `tools` and `thinking` settings. The additions are the `compaction` field and a `max_tokens` value with room for a summary.

On success, the response contains a single signed `compaction` block, no other content, and `stop_reason: "compaction"`. That block stands in for the summarized messages on later requests.

The beta header is needed in two places. The compaction request carries `compact-2026-09-04`, and so does each subsequent request that includes the `compaction` block.

Availability covers the Claude API, Claude Platform on AWS, Google Cloud Vertex AI, Microsoft Foundry and Claude in Amazon Bedrock (`bedrock-mantle`). Supported models differ by platform. Claude Fable 5.2, Claude Mythos 5.2 and Claude Mythos 5.1 on Amazon Bedrock are examples of combinations to treat as unavailable.